The Supplemental Anthropic Interviewer Privacy Policy, which covers participation in Anthropic research studies, surveys, or interviews, is an addition to the Anthropic Privacy Policy and should be read together with it. Where the supplement addresses a matter, it applies in addition to the Privacy Policy for that matter. Any capitalized term that the supplement uses without defining carries the meaning given in the Privacy Policy.